The team behind an internal contract-drafting tool has staff ready to look at flagged Claude activity themselves and wants to know who can hand them that job in place of Anthropic's human reviewers. On Claude Platform, the relevant setting is Anthropic Human Review, and the ability to switch it off comes with Enterprise Frontier Safeguards (EFS), which is in beta.

When an Organization Admin accepts the EFS terms for the organization, an Organization Admin becomes able to turn off Anthropic Human Review. Acceptance therefore does two things: it grants EFS access, and it unlocks this control. In a workspace that uses EFS, Anthropic Human Review is always off, and the organization is responsible for reviewing the Safety Cases that Anthropic sends. The drafting-tool team should name those reviewers as part of its planning.